# Decision guide: separating project memory in Claude Desktop on 3P

Every project in Claude Desktop on third-party (3P) has a memory folder at `local-agent-mode-sessions/.../spaces/<projectId>/memory/`. In version 20.10192.0 or later, Claude can by default read between that folder and the user's own memory. Three choices follow from what you want to control.

**You only want project tasks to leave the user's notes unchanged.**
No setting is needed. Tasks inside a project, scheduled ones too, read and update the project's memory and don't change the files under `local-agent-mode-sessions/.../memory/memory/`.

**One project should stand apart.**
The user handles this. On the project's page, they click the **Memory** row and switch off **Use account memory**.

**Project memory should stand apart for all users.**
An administrator adds two tool names to `disabledBuiltinTools`:

```json
[
  "mcp__cowork__memory_list",
  "mcp__cowork__memory_read"
]
```

This choice reaches beyond projects. With these entries in place, Claude also can't read the user's memory in scheduled tasks that run outside a project. If people rely on scheduled tasks that draw on their notes, the per-project toggle avoids those entries altogether.

| Goal | Who acts | Control |
|---|---|---|
| Project tasks don't edit the user's notes | Nobody | Built-in behavior |
| Separate one project | User | **Use account memory** off |
| Separate projects for everyone | Administrator | Two `disabledBuiltinTools` entries |